**Two separate penalties for editing a system prompt: price and rejection**

Changing the system prompt of a running Claude Messages API conversation carries two independent risks.

The first is price. Anthropic's October 20, 2026 test added 25 tokens to a cached conversation of about 101,000 tokens (5-minute cache, adaptive thinking, no tools). At either end of the system prompt, those tokens left nothing to read from the prompt cache, and the whole prompt was written again. Sent as a mid-conversation system message, or placed at the end of the newest user turn, they were the only text written. At list prices, the prompt side of one request on Claude Opus 5.5 cost $0.50 for the edit and $0.020 for the system message. Claude Fable 5.1 cost $1.26 and $0.026, and Claude Sonnet 5.5 cost $0.25 and $0.010.

The second is rejection. A thinking block holds the model's reasoning from an earlier reply, and the Claude API runs prefix checks on thinking blocks that a request sends back. A system prompt edit in such a request can return a 400 error on Claude Fable 5.1, Claude Opus 5.5, Claude Sonnet 5.5, and Claude Haiku 5.5. The October prices come from requests that left `prefix_mismatch_behavior` unset; the API let their failing thinking blocks through and accepted the edits.

A November 9, 2026 test showed the rejection directly, with caching off. On Claude Opus 5.5 and Claude Fable 5.2, using adaptive thinking and `prefix_mismatch_behavior` set to `"error"`, a reworded system prompt got the 400 error, as did one tool added to `tools`. Both failed in a conversation that had never been compacted. Both also failed directly after a compaction (a summary of the context) whose reply contained a thinking block.